**Added "answer directly, skip the reasoning" to my Claude Haiku 5.5 prompt, and the thinking token counts barely moved. Should I word it more strongly?**

Rewording isn't the dependable fix on this model. With adaptive thinking, Claude decides per request whether and how much to think, and on Claude Haiku 5.5, Claude Sonnet 5.5 and Claude Fable 5.2 a prompt doesn't reliably bring that amount down. Lower the effort level instead. Effort is the calibrated setting for steering adaptive thinking, whereas prompts are sensitive to exact words.

Then rerun the same requests and compare `thinking_tokens` in the response's usage:

```json
{
  "usage": {
    "output_tokens": 505,
    "output_tokens_details": {
      "thinking_tokens": 163
    }
  }
}
```

Compare answer quality too, because less thinking can hurt tasks that need it.